**Decision guide: which terms cover this Claude account?**

Start by identifying the plan that the account belongs to.

**The account is on Claude Free, Pro or Max.** These are Anthropic's consumer products, and Claude Code counts as consumer use when it runs from an account on one of these plans. Consult Anthropic's separate privacy information for consumer products. The rest of this guide does not describe these accounts.

**The account is part of an organization's Team or Enterprise plan.** This is a Claude for Work account, which, like the Anthropic API, is a commercial product. Three layers are worth checking.

1. *The governing agreement.* Use of the account falls under the agreement that Anthropic has with the organization. A member who wants to know what it says should contact the Primary Owner, the person the organization has designated to manage Work accounts.
2. *Anthropic's consumer terms and Privacy Policy.* These depend on Anthropic's role. Where Anthropic acts as the data processor for the Claude for Work plan, neither the Consumer Terms of Service nor the Privacy Policy applies. The Privacy Policy does describe how Anthropic collects, uses, and shares personal information in cases where it acts as a data controller while providing Claude services to the organization.
3. *Internal rules.* The organization may have written its own policies about how Claude for Work is used. Guidance on those also comes from the Primary Owner.

A member on a Team plan who reads only the Consumer Terms of Service is therefore looking at the wrong text for use where Anthropic is the processor. The agreement with the organization is the one that governs.